**Incident review: sessions kept failing after a rollback**

*An illustrative case on a self-hosted Claude Managed Agents server.*

**What happened.** An operator added a gateway model, `acme-sonnet`, under `models.settings`, the file-only map that changes or extends the server's built-in model catalog by model ID:

```yaml
models:
  settings:
    acme-sonnet:
      fast_supported: false
      inference_geo_supported: false
      forced_tool_choice_supported: false
      system_message_supported: true   # never tested against the gateway
```

Clients began sending `system.message` events. The inference provider refused messages with the `system` role on this model, and turns failed. The operator set the field to `false` and restarted the server, but the sessions that had already received the event went on failing.

**Cause.** `system_message_supported` controls whether sessions on a model accept `system.message` events. When the provider refuses such a message, all later turns of a session that received the event fail, and reverting the field does not repair them. The field should be `true` only once provider support has been confirmed for that model.

**Lines that were not at fault.**
- `fast_supported` states whether the model takes `speed: "fast"`. It was mandatory here, since `acme-sonnet` is an added model whose ID isn't a known model's ID plus a hyphen and more text.
- `inference_geo_supported` states whether the model takes `inference_geo`.
- `forced_tool_choice_supported` states whether the model accepts a request that forces it to call one tool. The server forces a tool only to run a `web_search` or `web_fetch` call, and `false` stops it from ever doing so on this model.

**Follow-up.** Entries for models already in the catalog now list only the fields being changed, because an omitted field keeps its built-in value.